# Admin briefing: three checks before rolling out Claude for Google Workspace

Claude for Google Workspace adds a Claude sidebar to Google Docs, Sheets, and Slides and is in beta for Pro, Max, Ultra, Team, and Enterprise plans. Review these points before installing it for a group.

**1. Know which terms apply.** To produce a response, the extension sends Claude content from the open file, the user's messages, and any attached files. On Team and Enterprise plans, your organization's Commercial Terms and Data Processing Addendum govern that content. On Pro, Max, and Ultra, the Consumer Terms and Privacy Policy govern it. Anthropic does not use the content to train its models, and its use of data received from Google Workspace APIs adheres to the Google API Services User Data Policy, including the Limited Use requirements.

**2. Read the extra permission requests.** Beyond the two permissions the extension needs, Google may request permissions for two features, even from people who don't have them. Native Google charts in Slides comes with the ability to create spreadsheets and to read, change and delete any spreadsheet the user can open. Auto-open in Docs and Sheets comes with the ability to create triggers, meaning code that runs without the user starting it. Assume that a grant made in one app covers Docs, Sheets, and Slides alike.

**3. Note the two coverage gaps.** Zero Data Retention (ZDR) is unavailable, so standard retention applies. Because the beta doesn't support third-party inference, there is no way to deploy the extension with zero retention today. HIPAA-ready organizations are not covered either, and the extension must not be used with protected health information.